A question like "what are my obligations for System X?" is meant to get an analysis worked out in conversation, not a lookup in a table of EU AI Act duties. Anything needing a formal record goes to `/aia-generation`, which produces an impact assessment. The reasons given include that article mapping is complex and that the lawyer owns the obligation analysis. "Don't declare obligations from a table" is the name of this guardrail for Claude in the `/ai-inventory` skill, from the ai-governance-legal plugin in Anthropic's claude-for-legal repository.